**Q: We moved to Claude Platform on AWS. Can I keep my file download command with the Anthropic bearer key and just swap the hostname?**

More than the hostname changes. For Download File (beta Files API) on Claude Platform on AWS, the request is signed with AWS SigV4 using your AWS credentials, and it carries a session token header and a workspace ID header:

```bash
curl https://aws-external-anthropic.$AWS_REGION.api.aws/v1/files/$FILE_ID/content \
    -H 'anthropic-version: 2026-10-21' \
    --aws-sigv4 "aws:amz:$AWS_REGION:aws-external-anthropic" \
    --user "$AWS_ACCESS_KEY_ID:$AWS_SECRET_ACCESS_KEY" \
    -H "x-amz-security-token: $AWS_SESSION_TOKEN" \
    -H "anthropic-workspace-id: $ANTHROPIC_AWS_WORKSPACE_ID"
```

The region appears twice, in the host and in the `--aws-sigv4` string. The access key pair goes in `--user`, the session token in `x-amz-security-token`, and the workspace in `anthropic-workspace-id`.